An inline height above 500px, a scroll container nested inside another, a touch target under 44pt, or contrast that misses WCAG-AA in either the light or the dark theme each puts an MCP app's widget outside the rules for the Claude connector directory. These four limits are hard review criteria. They make up the widget layout row of `directory-checklist.md`, a reference file of the `build-mcp-app` skill in the `mcp-server-dev` plugin.